# Anatomy of a Chain-of-Thought Text to SQL Prompt

Text to SQL is the task of turning a question in ordinary language into a structured SQL query. Chain-of-thought prompting asks the model to break a problem into steps before answering, which can help with queries that need several operations or a careful reading of the schema. The Claude Cookbook guide "Text to SQL with Claude" (published September 23, 2024) combines the two in a Python function, `generate_prompt_with_cot(schema, query)`.

The prompt it returns has five parts in a fixed order. A role line comes first: "You are an AI assistant that converts natural language queries into SQL." The database schema follows inside `<schema>` tags, then worked examples inside `<examples>` tags, then the user's question inside `<query>` tags. Output instructions close the prompt.

Each worked example sits in its own `<example>` tags and holds three things: a `<query>`, a numbered `<thought_process>`, and the `<sql>` that results.

```
<example>
<query>List all employees in the HR department.</query>
<thought_process>
1. We need to join the employees and departments tables.
2. We'll match employees.department_id with departments.id.
3. We'll filter for the HR department.
4. We only need to return the employee names.
</thought_process>
<sql>SELECT e.name FROM employees e JOIN departments d ON e.department_id = d.id WHERE d.name = 'HR';</sql>
</example>
```

The numbered lines cover the decisions behind a query: the tables to join, the keys to match, the filter, and the columns to return.

The closing instructions ask Claude for the same shape:

```
Within <thought_process> tags, explain your thought process for creating the SQL query.
Then, within <sql> tags, provide your output SQL query.
```

Reasoning is therefore requested first, and the SQL arrives afterward in a separate block that code can pull out on its own.